Agent Skills, the Claude Platform feature for packaging instructions, metadata and optional resources that Claude draws on when relevant, has two properties worth recording about its status and its data. Its release status is stable. Its eligibility for zero data retention (ZDR) is "not eligible," and Skill data is retained according to standard policy instead. The stable label says nothing about retention, so the two facts need to be checked separately.